**I created an org webhook on the Claude API yesterday and didn't save the secret from the response. I figured I could just read the endpoint again and get it back. Is that possible?**

It isn't. The `signing_secret` field, a value with the prefix `whsec_`, comes back in the response to `POST /v1/organizations/webhooks`, and no read of the endpoint returns it afterward. It's the secret that Anthropic signs deliveries to that endpoint with.

Since yours is lost, the way to get a replacement is to regenerate the signing secret. For future endpoints, have the code that creates them store `signing_secret` as soon as the response arrives. Organization webhook endpoints are in beta (header `anthropic-beta: webhooks-2026-10-07`), are turned on per organization by Anthropic, and are unavailable with HIPAA readiness enabled.